# Review comments on an internal wiki page about Claude for M365 telemetry

A colleague drafted four statements about the metrics, the labeled counts that the Claude for M365 Office add-ins send to Anthropic. Each needs a correction.

> "When Word rejects an edit, its error message is sent."

The message is not included. For a refused edit from Claude's text or list editing tools, or a refused suggestion, the metric says which entry on a fixed list of sentences and error codes matched, or only that nothing matched. A sentence match implies Word's messages are in English. Script-based edits fall outside this count, and no other metric, usage event, or trace or log sent to Anthropic has the value.

> "If a draft is over Outlook's limits, traces show why."

Traces and usage events lack that label. When Open fails on a draft Claude wrote, it is the metric that can name the subject, the recipient count, one recipient's name or address, or the HTML as over the limit.

> "Usage events never mention missing drafts."

They do in one case. After Outlook refuses to open a draft Claude saved in the mailbox, the add-in checks with Microsoft Graph. A "gone" answer appears in usage events as well as the metric. "Still exists" and "couldn't find out" appear on the metric only, not on usage events or traces.

> "Permission prompts are counted with no detail about the response."

The count of answered prompts distinguishes three inputs: a mouse, finger, or pen; a key pressed on one of the prompt's buttons; and a key pressed elsewhere in the pane. It also notes whether Enter was pressed while the prompt was open and nothing in the pane had keyboard focus. Other metrics and usage events carry neither detail.